**Worked example: three failures in a linked Claude Console organization**

Priya administers a linked Claude Console organization with Enterprise Frontier Safeguards. The Claude Compliance API is on for her organization and off for its parent.

**First failure.** She calls the API with an older key and receives a 400 of type `invalid_request_error`:

```text
The Compliance API is on for this organization and off for its parent organization, and this key is not restricted to this organization. Create a new key restricted to this organization.
```

The response has `api_key_not_restricted_to_organization` in `error.details.error_code`. Her key was created in this organization before the Compliance API turned on for the organization alone, and a key of that age can cover every organization under the parent. She creates a new Console Admin API key in her organization, which is restricted to it, and resends.

**Second failure.** A colleague whose key belongs to the parent organization also sees a 400 `invalid_request_error`, with this message:

```text
Compliance API is not enabled for this organization
```

His key is valid. The API is not enabled for the organization or parent organization that a key belongs to whenever this message appears, and every endpoint returns it until the API is enabled, or after an administrator turns it off. The fix is to enable the API and resend. Priya's organization is the exception to this rule: certain endpoints keep working for it while the parent's API is off.

**Third failure.** Later, someone deactivates Priya's new key, and her calls return 401 Unauthorized. That status covers a key that is unrecognized, deactivated or expired. Retrying is pointless until the key is re-enabled or replaced.